**Q: Newbie here. I copied a snippet with `tool_choice: {"type": "any"}` and got a 400. Would naming one specific tool get around it?**

No, both are forms of forced tool use, meaning the request requires Claude to call a tool. Some Claude models don't support that, and they reject `{"type": "any"}` and `{"type": "tool", "name": "..."}` alike with a 400 `invalid_request_error`:

```text
tool_choice: type "tool" and "any" are not supported for this model.
```

On such a model, two `tool_choice` types work: `auto`, which is the default, and `none`. Fix the value everywhere you send it, because the Claude API's token counting endpoint rejects those two forced types for these models just as a regular request does.